**Zero code, no Python, no Node. One terminal command to ask Claude something?**

Use `ant messages create`, from `ant`, the command-line tool for the Claude API:

```bash
ant messages create \
  --model claude-opus-5-6 \
  --max-tokens 1000 \
  --message '{role: user, content: "How do heat pumps work?"}'
```

What appears in your terminal is the Messages API's JSON response, with Claude's answer inside its `content` array. Either credential works: a sign-in from `ant auth login`, or an API key in the `ANTHROPIC_API_KEY` environment variable, which the CLI reads automatically. If you authenticate with a key and never had a reason to install `ant`, do that first, for instance with `curl -fsSL https://platform.claude.com/install/ant.sh | sh` on macOS, Linux or WSL.